How much human intervention a tool needed before a solution was finished is the measure on which Claude consistently came out best in one company's internal testing. The company was HubSpot, which built its benchmarks from a battery of engineering tasks drawn from its own real work. Its Developer Experience AI team's Engineering Lead, Francesco Signoretti, separately judged that Claude Code outperformed some of the other tools HubSpot was developing or trying at solving everyday problems.